Enterprise Frontier Safeguards (EFS, in beta) through a software vendor relies on a bucket and key that the company holds itself. Once it has accepted the terms in Anthropic's Verification Portal, the company asks the vendor how to set up both. The vendor connects the bucket and key and turns on EFS in its product. For these requests, the company should not add cloud resources in the Claude Console.